The Transcript bucket in Enterprise Frontier Safeguards (EFS, in beta) contains prompts and responses written in a form your team can read. Those Transcripts might cover requests that never result in a Safety Case (a record your team reviews), so plan who has read access to the bucket. Anthropic's own identities can't read the Transcripts stored in it.